`version`, inside an `agent` object of type `agent`, pins a Claude Managed Agents session to one specific version of the agent. The value is an integer: agent versions start at 1 and increase with each update that changes the agent. Creating or updating an agent returns the number, available below as `agent.version` in the Python SDK.

```python
session = client.beta.sessions.create(
    agent={"type": "agent", "id": agent.id, "version": agent.version},
    environment_id=environment_id,
)
```